**The capture Stop hook on remote test runners**

The capture Stop hook used to test Claude Code self-hosted environments (public beta on Team and Enterprise plans) normally appends each turn's final reply to a local file that the test script reads. When the test runners are on separate infrastructure, such as a persistent Kubernetes fleet that the CI job can't share a filesystem with, the file write is replaced. The hook instead sends a POST to an endpoint on which the test driver listens. Install a capture hook only on runners that serve your test environment.